To learn whether Claude can already reach a business owner's software, Anthropic's Small Business plugin begins with a search on the brand and, if needed, a single further search on the type of product. For ServiceTrade, the first attempt uses the exact name and the fallback uses a category such as `"field service management"`. Only one category retry is prescribed, and only if the name search brings back nothing relevant. The build-connector skill runs both searches through `ToolSearch`, starting with a call like this:

```
ToolSearch({query: "ServiceTrade", max_results: 5})
```